`"compaction": {"type": "summarize"}` turns a Claude Messages API call into a compaction request (beta header `compact-2026-09-04`), and the API summarizes every message in that call. Keep-tail compaction therefore omits the recent turns from it. This body carries only an older turn:

```json
{
  "model": "claude-opus-5-6",
  "max_tokens": 16000,
  "messages": [
    {"role": "user", "content": "Name the main entities for a recipe app."},
    {"role": "assistant", "content": "Recipe, Ingredient, and Step."}
  ],
  "compaction": { "type": "summarize" }
}
```